Getting spans flowing again after the Claude API has disabled an OpenTelemetry destination takes a repair, a check and a click. Repair the cause first. Then open the OpenTelemetry settings page in the Claude Console, make sure the **Workspace** filter reads **All**, and click the destination. Expect export to restart in about a minute after the last step, and expect that a stale **Failing** state may linger in the **Delivery** column until another delivery occurs. The check is the **Send test** button, and the last step is **Enable**.